**We run Claude Code with feature-flag fetching turned off. I asked Claude to keep a scheduled task across sessions. Where is it stored, and how do I get it into a new worktree? Could I symlink `.claude`?**

With feature-flag fetching off, Claude Code saves a task that you asked to keep across sessions in the project's `.claude/scheduled_tasks.json` file.

A symlink won't work. Claude Code returns an error when either the `.claude` directory or the `scheduled_tasks.json` file is a symlink. To run the saved task in another folder, such as your new worktree, create the task again in that folder.